**Needs that point to label transfer**

A lab may have a new dataset and an existing atlas to annotate it with, or several studies whose cell type annotations should agree. It may want to save time by skipping re-clustering and manual annotation, or gain quality from reference annotations that experts curated. For each of these four situations, the scvi-tools skill in Anthropic's knowledge-work-plugins repository (bio-research plugin) recommends the same technique in its label transfer reference: reference mapping, in which a model pre-trained on annotated data predicts cell types for the new data.